Anthropic does not sign the short-lived JWTs that your back end presents as client assertions to authenticate an OAuth app in Claude Platform OAuth (beta). The signing happens in your own infrastructure, in a service that also publishes its public keys in the JSON Web Key Set (JWKS) format. That service is your identity provider, and its issuer is the `iss` value of the client assertion.